**Why a blocking model hook checks `to_model`**

A hook that refuses a switch every time it runs can end up rejecting models it was never meant to stop. The reason is that Claude Code bypasses matchers when a switch target has no canonical name it can work out, as with a custom ID known only to an LLM gateway, and all hooks on the event fire. Reading the `to_model` input field and blocking only on the intended ID avoids this. The advice applies to PreModelSwitch hooks, which need Claude Code v2.1.251 or later.